As an Anthropic-defined client toolset, the computer use tool is declared once and expands into many tools. A single `{"type": "computer_toolset_20260801"}` entry in the `tools` array of a Claude API request makes 17 member tools available, among them `screenshot`, `left_click`, `type` and `zoom`. "Client" means that your application runs every call, in an environment you control. With the Python SDK:

```python
import anthropic

client = anthropic.Anthropic()

response = client.messages.create(
    model="claude-opus-5-6",
    max_tokens=1024,
    tools=[{"type": "computer_toolset_20260801"}],
    messages=[{"role": "user", "content": "Save a picture of a cat to my desktop."}],
)
```